A video editor wants Claude to help sort clips on a shared studio workstation. Before installing the add-on her studio built, she asks two questions: could it open folders that her account is locked out of, and will it send her files somewhere?

The add-on is a desktop extension, a local MCP (Model Context Protocol) server packaged with MCPB (MCP Bundles) that runs on the device inside Claude Desktop. It runs locally under her own user permissions, so it can reach only what she can reach. Folders closed to her account are closed to the extension too.

On the second question, a desktop extension transmits no data unless it is explicitly designed to. She should therefore ask the studio's developer whether this one was built to send anything out.